**Withdraw, for domain claims in Claude for Government**

**Withdraw** is the control that appears next to an unverified domain claim on the Claude for Government Identity and access page. A tenant administrator clicks it to take back a claim on a domain that has not been verified. It is meant for unverified claims. Removing a domain that has already been verified is handled differently and requires contacting Anthropic.